Claude artifacts, the decks, documents, designs and other items that Claude makes for a user, can be changed in several ways. The user can edit on the canvas or on a phone, leave a comment for Claude, or ask for the change in the conversation. Anthropic lists these options under the heading "Edit your way".